**Code review: request cleanup in an LLM gateway for Claude Code (Python)**

```python
def prepare(headers, body, allowed_betas):
    values = headers["anthropic-beta"].split(",")
    headers["anthropic-beta"] = ",".join(v for v in values if v in allowed_betas)
    body.pop("safeguards", None)
    for entry in body["messages"]:
        if entry["role"] == "system":
            entry.pop("output_config", None)
    return headers, body
```

**Beta filter.** The request's `output_config` field carries effort, structured-output format and task budget settings, each tied to a separate beta header. This filter can drop those headers while the field passes. On Amazon Bedrock and Google Cloud's Agent Platform upstreams, a broken pair shows up as a `400` naming `output_config`, often `Extra inputs are not permitted`. Forward the field and its headers together.

**Removing `safeguards`.** Delete this line. The field pairs with the beta value that requests server-side classifier review in auto mode, currently `dangerous-tool-use-2026-09-03`. A name-based filter must allow that value, and the field must still be forwarded. The response path must return responses and streaming events unchanged, including `safeguard_results`, which holds the review, and tool-use IDs.

**The loop.** On models such as Opus 5.5, Sonnet 5.5, Haiku 5.5, Fable 5.2 and Fable 5.1, per-turn effort travels as `output_config.effort` on `role: "system"` entries, paired with a beta header. An entry may have empty content, and stripping its field causes a `400` with `messages.N: system content must contain at least one block`. Forward both, or set `CLAUDE_CODE_DISABLE_EXPERIMENTAL_BETAS=1`.

**System entries generally.** They are expected. Claude Code sends some reminder and attachment text this way, with no beta header, for Claude Opus 4.8, later releases and unrecognized model IDs. After a `400` such as `Unexpected role "system"`, it retries without them. An alias of a model released before Opus 4.8 needs a `modelOverrides` entry in distributed settings to stop them.